# How to Send an Authentication Header to Your Telemetry Collector

The `anthropic_telemetry_destination` resource of the Anthropic Terraform provider exports spans to an OTLP/HTTP endpoint. Its `headers_wo` argument holds request headers that the API attaches to every delivery, typically the collector's authentication header.

**1. Check your Terraform version.** `headers_wo` is a write-only argument, and setting one needs Terraform 1.11 or later. Write-only values never enter Terraform state and never appear in plan output.

**2. Add the headers and a version number.** The argument is a sensitive map of strings. The URL and the header value below are placeholders.

```terraform
resource "anthropic_telemetry_destination" "example_telemetry_destination" {
  endpoint_url       = "https://gateway.example.com"
  workspaces         = { all = {} }
  headers_wo         = { authorization = "<collector credential>" }
  headers_wo_version = 1
}
```

**3. Stay inside the limits.** You can set up to 20 headers. A name has at most 128 characters, and two names can't differ only in case. A value must be printable ASCII of at most 4,096 characters, with no space at its start or end. All names and values combined may total 16,384 bytes at most.

**4. Avoid reserved names.** Examples of rejected names are `host`, `cookie`, `user-agent`, and anything that starts with `content-`, `proxy-`, `x-forwarded-` or `anthropic-`. The check treats `_` as `-`.

**5. Change the version with every edit.** Terraform cannot see that a write-only value changed. To add, change or remove a header, edit the map and set `headers_wo_version` to a different number; any number works. The provider then sends every configured header in place and removes the others. The version number itself is not sent to the API.

The API never returns header values, so reads show only `header_names`.